The two-person infrastructure team at a small game studio has rarely had an incident bad enough to wake anyone. Their playbook test came back with no harmful diagnoses, and one of them wonders whether that proves Claude would page the right person in an emergency.

It may prove nothing, according to the replay protocol in Anthropic's On-Call Kit (`eval/replay.md`). The holdouts, resolved incidents the playbooks were not mined from, must span the failure classes and include page-severity incidents where history has them. The bar of zero 🚫 Harmful grades, a grade that includes wrong paging decisions, is only meaningful if the paging dimension actually gets exercised.

If the studio's history offers no page-severity holdouts, the results file must say that the paging dimension is untested. The kit's wording is: "never let 'zero harmful' read as tested when it's vacuous."